**Draft revisions when choosing products for MCP Enterprise-Managed Authorization**

An identity provider and an authorization server used for Enterprise-Managed Authorization in the Model Context Protocol (MCP) may not follow the same revision of the underlying token definition, because implementations track different ones. The way to find out which revision a product targets is to read its vendor's documentation. The definition in question is draft-ietf-oauth-identity-assertion-authz-grant from the IETF OAuth working group, which specifies the Identity Assertion JWT Authorization Grant, or ID-JAG.